# Picking the model a subagent runs on (Python Agent SDK)

With no override in its definition, a Python Agent SDK subagent gets the model that Claude Code selects through the subagent model order. A developer who wants to make that choice can supply a full model ID or a short alias; `"haiku"`, `"sonnet"`, `"opus"` and `"inherit"` are examples of accepted aliases. The value belongs in the optional `model` field of `AgentDefinition`.

```python
from claude_agent_sdk import AgentDefinition

summarizer = AgentDefinition(
    description="Summarizes code changes",
    prompt="Summarize the diff.",
    model="haiku",
)
```